**First step for a Zoom Meeting SDK integration in Unreal?**

Check versions before you write any code. The Meeting SDK Unreal Guide, which ships in the partner-built Zoom plugin in Anthropic's knowledge-work-plugins repository, opens its practical guidance with this instruction: "Validate wrapper version alignment before coding." The wrapper here is the Unreal Engine layer that exposes the Zoom Meeting SDK to C++ and Blueprint.

As a point of comparison, the guide itself was validated against the local package `zoom-meeting-sdk-unreal-engine-6.1.5-full` for `UE v5.4.3`. The version check comes ahead of the guide's other two steps, which concern method availability and cross-checking behavior.